A student teacher shares a lesson built on a set of historical letters from her school's curriculum. When the tiered worksheets come back, the letters are cited rather than printed in full, and she wonders whether something was left out by mistake.

The omission is intended. For copyright reasons, the social studies reference of the `k12-lesson-differentiation` skill, included with Claude for Teachers, tells Claude not to reproduce primary source text or curriculum source-set descriptions verbatim. Claude is to provide citations and pointers only. The same rule requires that student-facing analysis tasks be original, so the questions on her worksheets are newly written rather than copied from the curriculum. The citations and pointers tell her which documents the tasks refer to, and the letters themselves remain in her curriculum materials.